**Questions and Answers About Omni Analytics**

Omni Analytics is an AI analytics platform powered by Claude. These answers follow its Claude Marketplace listing.

*Why does Omni say its answers are consistent?*
The listing attributes reliable, consistent answers to a common base: a governed, collaborative foundation of logic and context about the organization's data, which both people and agents can query and build on.

*Whose permissions apply when a query runs?*
Every query runs with the user permissions defined in the organization's data model. Omni presents this as built-in security.

*What can happen to a dashboard built in Claude?*
A prototype dashboard built quickly in Claude can become a governed, shareable Omni app that is live and interactive, and that app can be brought back inline with Claude. Once imported to Omni, dashboards and apps can be managed centrally.

*Who bills for the Claude usage?*
Omni Analytics supports linked billing, which is in beta. A customer whose Claude Platform organization is billed directly by Anthropic can link that organization in Omni Analytics, after which Anthropic bills the customer for the Claude usage there.

*Which payment methods work with linked billing?*
The customer can pay as they go or apply an existing Anthropic commitment. Some credits can't be used.

*Is an Omni subscription part of that bill?*
No. Any subscription charged by Omni Analytics is billed separately.